**Q: Any numbers on whether Composer improved Vapi's activation?**

The Claude case study on Vapi reported three. It compared users who engaged Composer, Vapi's Claude-powered agent for building voice agents through natural language, with users who didn't. Composer users were 2x more likely to reach 10 call minutes, the threshold that defines initial activation. They were nearly 3x more likely to reach 100 call minutes, Vapi's milestone for sustained platform usage. The third figure concerns recovery: users who engaged Composer after a failed first call were 3x more likely to reach deep activation rather than churning.